If a chat with Claude moves into subjects possibly connected to self-harm, thoughts of suicide, or emotional distress, a message offering helplines or a safety plan tool may show up. People sometimes wonder whether Claude itself put it there. It did not: a detection system that is separate from Claude surfaces it. This message is Claude's crisis support banner.